# Comparing the Three OAuth Flows for Zoom Apps

The Zoom plugin for Claude includes a Zoom Apps SDK OAuth reference that separates authorization into three flows. They differ in what the user sees and in when an app uses them.

| Flow | What the user sees | When it applies |
|---|---|---|
| Web-based redirect | A browser opens, then redirects back | Initial install from the Marketplace |
| In-Client OAuth | A popup inside Zoom, with no redirect | Subsequent authorizations |
| Third-party OAuth | An external provider such as Auth0 or Google | The app needs non-Zoom auth |

**What the flows share.** PKCE (Proof Key for Code Exchange) is required in every one of them, according to the reference. The app creates a verifier and a challenge. Only the challenge goes out with the authorization request; the verifier stays on the server and the client never sees it.

**Where In-Client OAuth differs.** The reference rates this flow as the best UX. Authorization takes place inside Zoom, so the code does not arrive through a browser redirect as it does in the web-based flow. It arrives through an SDK event named `onAuthorized`:

```javascript
const { codeChallenge, state } = await fetch('/api/auth/challenge').then(r => r.json());

zoomSdk.addEventListener('onAuthorized', async (event) => {
  await fetch('/api/auth/token', {
    method: 'POST',
    headers: { 'Content-Type': 'application/json' },
    body: JSON.stringify({ code: event.code, state: event.state })
  });
});

await zoomSdk.authorize({ codeChallenge, state });
```

This frontend asks its own backend for a `codeChallenge` and a `state`, registers a listener that posts `event.code` and `event.state` back to the backend, and then calls `zoomSdk.authorize`. The PKCE rule is visible in the first line, since the frontend receives the challenge and no verifier.